Exclusions in a supplier's bid go to two lists in the claude-for-manufacturing plugin. Quality clauses the supplier took exception to are placed in `clause_exceptions` with the supplier's wording, a list that may be empty only when all clauses were accepted. Any other exclusion or assumption is copied verbatim into `exceptions`. The overall position is `accepted_all`, `accepted_with_exceptions` or `not_stated`, the last of which never counts as acceptance, and the supplier-bid contract stores it in `quality_clause_acceptance`.